**Reading a request-rule configuration in Anthropic Sandbox Runtime (srt)**

Besides domain lists, srt accepts network rules on individual requests: `allowRead`, `allowWrite`, `askRead`, `askWrite`, `denyRead` and `denyWrite`, all under `network`. They are named and written like srt's filesystem lists. A read is a `GET` or `HEAD` request with no body, and anything else is a write. Since a write gets an answer too, `allowWrite` covers reads, and `askRead` and `denyRead` cover writes.

The srt README gives this example:

```json
{
  "network": {
    "allowedDomains": [],
    "deniedDomains": [],
    "tlsTerminate": {},
    "allowRead": ["docs.example.com"],
    "allowWrite": ["git.example.com"],
    "denyWrite": [
      "git.example.com/admin",
      {
        "path": "git.example.com/**/git-receive-pack",
        "unless": ["git.example.com/my-org"],
        "reason": "Push to my-org only"
      }
    ]
  }
}
```

- `allowRead` admits bodiless `GET` and `HEAD` requests to `docs.example.com`.
- `allowWrite` admits writes to `git.example.com`, and reads along with them.
- The first `denyWrite` entry is a plain string, a host followed by a path.
- The second entry is an object. Its `path` blocks pushes, `unless` holds the exception for `git.example.com/my-org`, and `reason` holds the text "Push to my-org only".

The `"tlsTerminate": {}` line turns on TLS termination, an experimental feature in which srt terminates HTTPS CONNECTs in-process so that it can see the decrypted requests, and can filter them via `network.filterRequest`. A host whose requests a rule has to read is refused unless `tlsTerminate` was set when the proxy started and `excludeDomains` leaves the host out. Termination runs on Node or on Bun 1.4 or later; with an older Bun, `SandboxManager.initialize` throws.